A newsletter editor built a button that clears out old mail, but after clicking it she is unsure whether anything happened. She wants a line in the conversation and an alert that marks the outcome.

Anthropic's Email Agent Demo gives actions both through `ActionContext`. Three methods inject messages into the chat session: `context.addUserMessage`, `context.addAssistantMessage` and `context.addSystemMessage`. Notifications use `context.notify`, which takes a text and two options. The `priority` is `"high"`, `"normal"` or `"low"`, and the `type` is `"info"`, `"success"`, `"warning"` or `"error"`.

```typescript
context.addUserMessage("User said this");
context.addAssistantMessage("Assistant responds");
context.addSystemMessage("System notification");

context.notify("Operation completed", {
  priority: "normal",
  type: "success"
});
```

Her action could add a system message after the archiving and notify with type `"success"`.